# Design note: who controls an autonomous monitoring agent

Stage 6 (Maintain) of the AI-native SDLC playbook lets Claude start work with no person in the path, running non-interactively through Claude Code in CI or as an Agent SDK service. A detection script sorts each metric reading into a tier by how many standard deviations (σ) it sits above the rolling mean: 1σ logs, 2σ diagnoses read-only, and 3σ may act. Several controls keep that arrangement accountable.

**Boundaries are configuration.** The tier limits are enforced from version-controlled config, and permissions and managed settings deny the agent production access.

**Everything is recorded.** Invocations, findings and triage decisions are each logged with a timestamp.

**People decide.** A service owner triages and approves findings. Any resulting change passes through the normal PR review gate. The only runbooks the agent may trigger are ones approved in advance.

Two 3σ cases show these controls at work. If the CI test failure rate breaches 3σ, the agent quarantines the flaky test or opens a revert PR, and the review gate makes the decision. If the post-deploy 5xx rate breaches 3σ while a deployment falls in the window, the agent triggers the rollback pipeline that already exists.

The agent also accounts for itself in the `intent.md` it writes, the planning document that restarts the pipeline. After a 5xx breach on a claim status endpoint, its "Action already taken" section stated that it ran the pre-approved `rollback-deploy` runbook at 14:02 and that the runbook reported version `8c41d07` live again at 14:04. Under "Open questions" it listed what it could not settle: who had asked for live status, and whether 60 seconds was too slow for them.